Microsoft Foundry, the Claude API, Claude Platform on AWS and both forms of Claude Models on Google Cloud (Anthropic managed and Google managed) let a refused request be retried on another model with discounted caching. So does Amazon Bedrock, along with bedrock-runtime. All of this availability is beta. Because Bedrock and the Google managed offering lack workspaces, the credit token there is tied to the identity of the caller. The feature is fallback credit.